Before data is pulled from the HubSpot CRM API, several questions need answers: which object associations matter, which properties to select, how to paginate through results, and what limits apply. An Agent Skill in the Claude marketplace plugin HubSpot Skills - Automations.app plans these points for read-only pulls. That skill is listed under the name hubspot-crm-api-readiness.